Farah maintains a research assistant made of one main agent and several helper agents. She supplied a folder of skills and turned on the shell tool for one helper, yet the model never receives an overview of the available skills.

The cause lies in which agent's settings are consulted. In Claude Managed Agents on Amazon Bedrock, the model gets a list of the sandbox skills, the skills in a folder supplied for the session's sandbox, only if the session's agent has the `bash` tool enabled. Only the `bash` settings on the session's agent count. Those settings apply to every agent in that agent's `multiagent` roster, the set of agents listed in its multiagent orchestration configuration.

Enabling `bash` on a helper has no bearing on the list. Farah enables `bash` on the session's agent, the main one, which meets the condition for her whole roster.